**What events were push notifications for MCP tasks supposed to cover, and how would they be delivered?**

SEP-1686, the Model Context Protocol (MCP) tasks proposal created 2025-10-20, raised push notifications as future work only, not as a defined feature. It suggested that a server could proactively inform clients in three situations: a task completes or fails, a task reaches a milestone or significant state transition, or a task requires input, which would complement the `input_required` status. For delivery, it named webhook-style mechanisms or persistent notification channels, with the choice depending on what the transport can do. Because the proposal is a historical record of the experimental `2025-11-25` feature, the current specification is authoritative.